An ideal Claude Cowork task produces a deliverable, such as a document, a financial model, a research memo, or a formatted report. The task counts as successful when the user got the output they expected, in the form they needed. For an organization rolling out Claude Cowork, the enablement program has to drive this shift in user habits, from chatting to creating.